**Q: I'm writing one wrapper that updates telemetry destinations on the Claude API, AWS and Google Cloud. Does each platform want its own version header value?**

You can share it. Anthropic's curl examples for Claude Platform on AWS and for Google Cloud (Anthropic managed) send the same two headers as the direct Claude API example for POST `/v1/organizations/telemetry_destinations/{destination_id}`:

```bash
-H 'Content-Type: application/json' \
-H 'anthropic-version: 2026-10-21'
```

Put those in the common part of your wrapper and branch on the rest. The direct Claude API adds an Anthropic API key as a bearer token. Google Cloud adds a bearer token from `gcloud auth application-default print-access-token`. Claude Platform on AWS adds SigV4 signing plus the `x-amz-security-token` and `anthropic-workspace-id` headers. Each platform also has its own base URL.